An indie game studio uses the Claude API to write quest dialogue. Plotting a storyline deserves deep work, but quick line tweaks later in the same conversation don't. The studio is still choosing a model and wants one that can ease off midway.

Per-message effort handles this. A `role: "system"` message with empty `content` and `output_config.effort` sets a new effort level for later turns, and the cached prefix still matches because the top-level value is untouched. Requests need the `mid-conversation-output-config-2026-07-01` beta header.

On the Claude API, the Messages API supports this beta on ten models:

- Claude Fable 5.2 and Claude Fable 5.1
- Claude Mythos 5.2 and Claude Mythos 5.1
- Claude Opus 5.6, Claude Opus 5.5 and Claude Opus 5
- Claude Sonnet 5.6 and Claude Sonnet 5.5
- Claude Haiku 5.5

Claude Fable 5 lacks support and returns a 400 error: `output_config.effort requires a model that supports per-turn effort; this model does not`.